`budget: null` is the update value that takes the session budget, the hard spend cap, off a Claude Managed Agents session. The change is permanent, since a removed budget can never be re-added to that session. It is announced through the `session.updated` event, which itself carries `budget: null`. No separate flag marks the removal.